A small studio that sells a houseplant-care journal has been waiting for Anthropic to approve its connector, so that new users get a way to sign up within Claude. The developer's plan is simply to keep waiting: she changed the OAuth app, the change started a review of the app, and she assumes the connector request will pick up afterward.

Waiting won't get the connector reviewed. The request was for sign-up from your connector, a Sign in with Claude beta feature that offers **Continue with Claude** in a dialog box. When a change to the app started a review, it canceled the open connector request and sent the connector back to **Test link only** or **Not approved**. She has to request the connector review again, and the time to do so is after the app's review ends. This is prerelease software, and its behavior can change.